# How Zoom MCP meeting search works

The partner-built Zoom plugin in Anthropic's knowledge-work-plugins repository includes a skill named `zoom-mcp`. It guides Claude in using Zoom's hosted MCP server, which gives AI agents tools for finding meetings, assets and recordings. The tool for searching meeting content is `search_meetings`.

According to the skill, `search_meetings` relies on AI Companion retrieval and is not a plain metadata filter. For the schema of a response and the way scopes behave, the skill tells Claude to regard the live MCP server as the authority.

The skill singles out two families of results as the ones that matter most:

- **Recap-oriented results** are the AI summary, documents linked to the meeting, recordings and related assets.
- **Recording-oriented results** are cloud recording references and transcript-capable resources.

Five key parameters are listed for `search_meetings`: `q`, `from`, `to`, `page_size` and `next_page_token`. The skill marks none of them as required. Calling the tool does need the OAuth scope `meeting:read:search`.

A search is the first step of one of the skill's key workflows. Claude sends a query in `q` with a date range in `from` and `to`, picks one of the meetings that come back, and passes that meeting's ID or UUID as `meetingId` to a second tool, `get_meeting_assets`:

```text
search_meetings
  q: "Q4 planning discussion"
  from: "2026-03-01"
  to: "2026-03-06"
→ choose a returned meeting
→ get_meeting_assets  meetingId: "MEETING_ID_OR_UUID"
```